A platform engineer at a travel-booking company maintains a capacity panel that sorts the company's Claude rate limits by the kind of group each limit belongs to. She upgrades to Claude API version `2026-10-21`, and every entry falls into the panel's "unknown" bucket.

Her panel reads rate-limit entries from the Admin API and sorts on `group_type`. Version `2026-10-21` no longer returns that field. The replacement is `group.type`, meaning the `type` field inside the entry's `group` object.

Three responses are affected: organization rate-limit entries, workspace rate-limit entries, and the response to setting a workspace's rate limits. The third is easy to overlook, because it belongs to a write operation. Her tool for adjusting a workspace's limits confirms each change by reading that response, so it needs the same edit as the panel. Under `anthropic-version: 2026-10-21`, both read `group.type`.